An email and a proposal from the same company can differ in tone, since tone shifts with content type and audience, but the brand's personality, its voice, is meant to remain constant in both. Holding voice steady means drawing on the guidelines' "We Are / We Are Not" attributes, choosing approved terms and rejecting prohibited ones, and keeping to the messaging framework and value propositions. This split is the "voice constant, tone flexes" model used by brand-voice-enforcement, a skill in Tribe AI's Brand Voice plugin for Claude Cowork.